**What should I add to my prompt to make Claude Opus 5.6's summaries more readable? They're choppy and I keep rereading them.**

Start by taking something out. When Claude Opus 5.6's writing is hard to follow, look through the system prompt for outdated style rules and remove them. A typical example is a rule telling the model to drop grammar for the sake of brevity.

In Anthropic's testing, Claude Opus 5.6 wrote more naturally without rules like that, and its writing was easier to read as a result. Apply the trimmed system prompt to new conversations only, because editing it mid-conversation can fail the prefix check and return a 400 error.